**HTTP 403 on Claude Platform message reads: token, role, variables, address**

HTTP 403 on a Safety Cases API message read (a request to read a flagged message) has several things to confirm on Claude Platform:

- The request sends an access token for flagged messages.
- That token has the `flagged_messages:read` scope.
- The user or service account behind the token holds the admin role.
- Neither `ANTHROPIC_API_KEY` nor `ANTHROPIC_AUTH_TOKEN` contains another credential. Unset any that does.
- The request comes from an address on the organization's IP allowlist, if the organization has one.